**Q: Install command for the TypeScript SDK that calls Claude on Microsoft Foundry?**

Run this in your project:

```bash
npm install @anthropic-ai/foundry-sdk
```

That installs the Anthropic SDK for Microsoft Foundry, the TypeScript library for accessing the Claude API via Microsoft Azure AI Foundry. Once it is installed, you import the client class from the same package name:

```ts
import { AnthropicFoundry } from '@anthropic-ai/foundry-sdk';
```

Watch the package name: `@anthropic-ai/sdk` is a different package, meant for the direct Claude API at api.anthropic.com. For access through Foundry, the one to install is `@anthropic-ai/foundry-sdk`.